**Getting a timeout object straight from the Claude SDK**

Removing an import is often tidier than rewriting it. If a Python module pulls in `httpx` just to build a timeout or a default client for the Claude API, its upgrade to `anthropic` 1.x can skip `httpx2` altogether:

```python
import anthropic

client = anthropic.Anthropic(timeout=anthropic.Timeout(60.0, connect=5.0))
```

This route is preferred wherever it makes the `httpx` import unnecessary. It relies on the SDK's re-exports, which are already `httpx2`-based and did not change in 1.x: `anthropic.Timeout`, `anthropic.DefaultHttpxClient`, `anthropic.DefaultAsyncHttpxClient` and `anthropic.DefaultAioHttpClient`.